**Q: I always thought of schema features as a data extraction thing. Is it a stretch to have Claude author an API reply body with one?**

It is not a stretch. Giving Claude's answer the format of an API response is a use case for structured outputs, the stable Claude Platform feature in which you send a JSON schema with the request and Claude's response follows it.

A typical body has four fields: `status`, `data`, `errors`, and `metadata`. You describe those fields in the schema and describe the situation in the user message, for example "Write an API response: request req_2abc3def has an invalid email." A supported model such as `claude-opus-5-6` then produces JSON in that format. In the Anthropic Python SDK, the schema can be a Pydantic class passed as `output_format` to `client.messages.parse`.